**Quick design check: an order-lookup bot on Claude Haiku 5.5 that calls my own tool and answers in JSON. Fine to disable thinking?**

Keep thinking on for those requests. With thinking off, Claude Haiku 5.5 can skip a tool call that it needs when the output is JSON, so your bot could return its JSON answer without having called the lookup tool.

For Claude API requests that combine JSON output with tools that you define, use adaptive thinking. Either omit the `thinking` field or send it explicitly:

```json
{"thinking": {"type": "adaptive"}}
```

Claude Haiku 5.5 does accept `{"type": "disabled"}` at `high` effort or lower, but this combination of JSON output and your own tools is a case where adaptive thinking is the right setting.